Percentile bands simulated from forward assumptions describe a hypothetical range, and a prep document must label them that way, not as a forecast or plan result, and apart from any probability of success the planning platform supplies. A peer or model comparison likewise needs a defined counterpart: either a model the advisor names or the closest-model match from the allocation read. When the analytics platform cannot return a given read, Claude is to state that and omit it, never substituting a read of its own. These limits govern follow-up analytics in `/pre-meeting`, a skill of Anthropic's Claude for Financial Advisors plugin.